"It's fine, but it doesn't sound like us," the owner of a neighborhood bike shop tells Jonas about his newsletter draft. Jonas has tried describing the shop's style with adjectives such as friendly and direct, and the drafts still come out bland.

Examples are the way to teach Claude a brand voice. On Claude.ai, Jonas uploads 2-3 pieces that represent the style, and Claude learns the voice from them, mirrors their tone, structure and phrasing patterns, and applies it consistently. Past emails that performed well make good samples. He picks three and writes:

```
I'm uploading three emails from last quarter that performed well. Compare my draft to these and revise to match our actual voice.
```

Since Claude takes its cues from the uploads, Jonas chooses emails that the owner agrees are typical of the shop.